Three fields make up a `compaction` block, the object that the Claude API's on-demand compaction beta (header `compact-2026-09-04`) returns as a conversation summary. `type` is `"compaction"`, `content` is summary text that a person can read, and `signature` is the block's signature. Later requests must include the block precisely as received, with the signature kept.

```json
{
  "type": "compaction",
  "content": "Summary of the conversation: ...",
  "signature": "EuYBCkQY..."
}
```